**Startup fallback versus pinning on Agent Platform**

Startup fallback is what Claude Code does on Google Cloud's Agent Platform, formerly Vertex AI, when the default model is unavailable: it switches to an earlier version or a lower-tier model as it starts. The fallback keeps the session usable, but it gives the administrator no say over timing. Pinning model versions, meaning assigning exact model IDs to aliases such as `opus` and `sonnet`, adds that control, because the administrator then decides when users move to a new model.